**Q: `reply_mode` is null on one of my Claude Tag Slack channels. What does Claude do there?**

Null on a channel means the channel stores no reply mode yet. Claude then follows the reply mode chosen in Slack, if one was, and otherwise uses `automatic`.

The `reply_mode` setting says how Claude takes part in the channel. In the Anthropic Terraform provider's `anthropic_beta_claude_tag_slack_channels` data source, its options are `always_awake`, `automatic`, `mention_only` and `thread`. Only a channel stores one, and no settings level passes one on, which is why it is always null on a workspace. Storing one is a one-way step: a stored reply mode can be changed but never cleared.